**Connected tunnel clients share incoming requests**

Any connected tunnel client of a Claude Enterprise MCP tunnel can receive a request. A tunnel client runs once per Helm pod or Docker Compose host, so with two installs of the tunnel stack a request can arrive at either install. Two requirements follow. Each install needs the same routes, and each MCP server must accept a request for a session that started through another install.